**I'm about to enable skill scanning for our Claude Desktop rollout. I assume harmless skills won't be affected at all, right?**

They can be, in two ways. While skill scanning (the check for malicious skills and plugins) is on, Claude Desktop on third-party (3P) enforces size and file type limits, and it refuses skills and uploaded plugins that fall outside them. A skill that contains a `.git` folder, for example, isn't saved. The app also changes some characters in the skills and plugins that it accepts, and those changes can break them. A harmless skill can therefore be refused or stop working once scanning is on.